**After refactoring our HTTP client, all Claude Tag API calls turned into 404s, even ones with no IDs in them. What did we break?**

Check whether the refactor dropped the beta header. Without it, every Claude Tag API endpoint returns `404`. Send this on each request:

```text
anthropic-beta: experimental-claude-tag-2026-10-21
```

The only other reason for `404` across all endpoints is that the API isn't enabled for the organization making the call. The Claude Tag API is a beta that is available to Claude Enterprise organizations only, so if the header is present and correct, confirm that yours is a Claude Enterprise organization.